Someone on Claude's Free plan who wants to bring context over from another AI service doesn't need to upgrade first. The same holds for people on Pro, Max, Ultra, Team, and Enterprise, since all of these plans include memory imports. To run one, use Claude on the web or Claude Desktop. Because memory imports remain experimental, some imported memories may not be incorporated successfully.